**Q: Most of our people just have the standard User or Admin role, nothing custom. How do I see whether MCP auto-connect reaches them?**

Read `built_in_roles_included` on the `mcp_server_managed_auth_updated` activity in the Compliance API feed (`GET /v1/compliance/activities`). This optional boolean says whether, after the change, enterprise managed authorization (auto-connect) extends to members who hold one of the organization's built-in roles, such as User, Admin or Owner, rather than a custom role. Those members are covered in addition to members whose custom role grants managed authorization.

The field describes whom managed authorization reaches. It is reported on every change, independent of how built-in role access is configured. The value before the change is in `previous_built_in_roles_included`.